# Decision guide: `onAction`, `ComponentContext` or `ActionContext`?

The UI State and Components Specification for the email agent in anthropics/claude-agent-sdk-demos (TypeScript, built on the Claude Agent SDK) gives code three handles for getting work done. Which one applies depends on where the code runs.

**A button or other interactive element should start an action.** Use the `onAction` prop that the React component receives. A click handler passes it the action's name and parameters, as in `onAction('filter_by_category', { category })`.

**A component needs backend operations.** These are reached through lifecycle hooks, if needed, by way of `ComponentContext`. It offers `uiState.get<T>(stateId)` and `uiState.set<T>(stateId, data)` for persistent UI state, `notify(message, type?)`, `log(message, data?)` and this method for running an action:

```typescript
triggerAction(templateId: string, params: Record<string, unknown>): Promise<ActionResult>;
```

**The code is an action's handler.** Its context argument is an `ActionContext`. Among the members it already had are `emailAPI`, `callAgent(options)`, `sendEmail(params)`, `addUserMessage(content)`, `addAssistantMessage(content)`, `notify(message)` and `log(message, data?)`. The specification adds a `uiState` object on top of these. Its `get<T>(stateId: string)` returns `Promise<T | null>`, with null meaning no such state exists, and its `set<T>(stateId: string, data: T)` returns `Promise<void>` and sets or updates the state as a whole.

**A notification needs a severity.** The two contexts differ here even though the method name matches:

| Context | Signature |
|---|---|
| `ComponentContext` | `notify(message: string, type?: 'info' \| 'success' \| 'warning' \| 'error'): void` |
| `ActionContext` | `notify: (message: string) => void` |

Only the component version accepts one of the four optional types. An action can pass a message string and nothing more.